**One shared folder for browser files is a mistake**

Pointing downloads and uploads at a single folder looks like a convenient shortcut when wiring up Claude's browser use tool. The effect is that page activity decides what can be uploaded: each file a webpage makes the browser download lands in the allowlisted location and turns into a valid upload. Give uploads their own directory, stocked only with files for the task, and keep the browser's download directory out of the allowlist that governs the `file_upload` member of `browser_toolset_20260801`.